A school district's technology coordinator is asked to stop Claude from pulling search results out of public Slack channels it isn't a member of, in one workspace only. He looks through Slack for a switch and finds none.

The control is Claude Tag's **Channels Claude can search** setting, and it lives in Claude's admin settings. Open [**Claude's access > Channels**](https://claude.ai/admin-settings/claude-tag?access=channels), choose the page for the scope to change, open its **Advanced** tab, and look in the **Channels** group. The setting is per scope, so it appears on the **Slack** page, on each workspace's page, and on each channel's page. For his case, the workspace's page gets **Only channels Claude is in**.

Changing the setting needs an Owner of the Claude organization, so the coordinator must hold that role or ask someone who does.